Marta teaches secondary school chemistry, runs on weekdays and lifts at a gym on weekends. She already uses Claude to plan lessons, and she wonders whether the same assistant could coach her training, since hiring a person for two sports feels like too much.

The Claude marketplace on claude.com lists a plugin for this purpose, called athletedata. Its listing describes it as "Your AI fitness coach inside Claude" and names the people it is meant for: runners, cyclists, triathletes, HYROX athletes and strength athletes. Marta falls into two of those groups, running and strength, so both halves of her week are within its stated audience. To start, she opens the athletedata page at claude.com/marketplace/plugins/athletedata and selects the "Add to Claude" link, which opens in a new tab.